**Our nightly script reapplies the same plugin installation settings, yet the activity log shows nothing from it. Are API writes even logged?**

They are. Writes through the Claude Enterprise Plugins API are recorded on your organization's Compliance API Activity Feed. The silence has a simple cause: a write that changes no field or setting records nothing, so reapplying values that are already in place leaves no event.

When the script does change something, the event is attributed to the API key. The actor is an `api_actor` that carries the key's `apikey_` ID. That same actor shows up in `created_by` on any plugin or version the key creates, which lets you match feed entries to inventory records by key.